**Two scheduled-task notices in Claude Code on the web**

Claude Code on the web received two notices about scheduled tasks in the 2.1.323 release of November 12, 2026. The first was a failure notification, sent when a scheduled task's run can't start because its settings require a sandbox that isn't available where it runs. The second was a warning in a cloud session's Delete dialog, shown when deleting the session will pause scheduled tasks that run in it.